# Annotated Watchlist: AI Governance in reg-feed-watcher

The Regulatory Source Catalog for the reg-feed-watcher skill, in the regulatory-legal plugin of Anthropic's claude-for-legal repository, suggests an eleven-entry starter pack for an AI governance team. The list below groups those entries.

**US federal.** The pack uses the Federal Register, filtered to FTC, HHS, NIST and Commerce, together with NIST Cybersecurity RSS.

**California.** It includes the California AG, which the catalog annotates "ADMT", and the California Privacy Protection Agency (CPPA). The CPPA has an email list only, with no RSS located.

**Europe and international.** Four entries fall here: the EU Commission Press Corner, the EDPB, the OECD AI Observatory and the Council of Europe.

**Commentators.** IAPP, the Future of Privacy Forum (FPF) and Artificial Lawyer round out the pack. Artificial Lawyer carries legal tech and AI regulation news over RSS at `https://www.artificiallawyer.com/feed/`.

**A related feed outside the pack.** The catalog lists a second legal tech publication, LawSites by Bob Ambrogi, at `https://www.lawsitesblog.com/feed`. It is an RSS feed that also covers regulation of legal AI. These URLs were verified as of May 2026.

**How to read the commentators.** IAPP, FPF, Artificial Lawyer and LawSites are secondary sources, which summarize regulators' output and are not regulators. The catalog instructs that their content be handled as leads and not authority, and that their items be tagged `[secondary source]` in the digest. Its example is a report that "the FTC issued X", which calls for finding X on ftc.gov first and relying on it afterward.